An academic who has developed her own adversarial prompts is thinking of applying to test Anthropic's safeguards, and she wants to know what happens to the prompts and reports she sends in. Anthropic's Model Safety Bug Bounty Program, run through HackerOne, sets this out as a term that participants agree to. All data submitted to Anthropic in connection with the Program, including data submitted to its products and services, may be used, stored, shared and/or published by Anthropic. That permission lasts indefinitely and applies in furtherance of Anthropic's safety research, model development and related purposes. Anthropic takes on no further obligation to the participant for such use. Her formal reports and the prompts she submits to Anthropic's products during Program testing both fall under this term.